A cautious customer of a threat-intelligence feed wants to know, before clicking anything, how to confirm that the Anthropic link really concerns this vendor and whether opening it commits them to something.

The vendor's developer can describe what follows a Claude Platform enrollment link. After login, Anthropic's Verification Portal shows the name of the vendor's Anthropic organization and the ID of the user profile, the record that identifies this customer's traffic. A card titled **Link your partner profile** names the platform, the user profile's ID, the customer's own organization, and when the invitation expires. The customer then chooses. **Link profile** accepts, and **Skip for now** continues to the portal without linking. The developer can display the profile ID in the product so that the customer has something to compare with the card.